**How do I point Claude Code at a file that I don't have open in VS Code? Do I need the full path?**

Part of the name is enough. In the prompt box of the Claude Code VS Code extension, type `@` followed by a fragment of the file or folder name, then choose from the matches. Typing `@auth`, for example, matches both `auth.js` and `AuthService.ts`. If you would rather use the mouse, right-click the file or folder in VS Code's Explorer and pick **Claude Code: Add to Chat**. Either method works for folders as well as for individual files.